After a demanding analysis step, Chidi wants his agent to return to its earlier, lighter configuration. He had raised it with `{ ultracode: true, effortLevel: "xhigh" }` through `applyFlagSettings()`, the TypeScript Agent SDK's `Query` method for changing settings mid-session, and he assumes that clearing both keys restores his startup values.

These two keys reset session state instead. `effortLevel: null` returns the session to the model's default effort level, not to the `effort` option of `query()` or an `effortLevel` from a settings file. `ultracode: null` turns ultracode off, as `false` does, without restoring a settings-file value, and the session keeps its current effort level unless `effortLevel` is in the same call.

```typescript
await q.applyFlagSettings({ ultracode: null, effortLevel: originalLevel });
```

Passing his saved `originalLevel` brings the earlier effort back. The method needs streaming input mode and is absent from the Python SDK.